A contractor joins a food-truck ordering app to add a Claude-written "today's specials" blurb. The release build is planned around App Attest, but the contractor has no test phone yet and can only run the app in the Simulator.

App Attest doesn't work in the Simulator. Claude for Foundation Models, the beta Swift package that the app uses, allows development without it, provided that the contractor has a Developer API key scoped to one workspace. That key comes from the Claude Console at https://platform.claude.com/. It goes into the `auth:` parameter:

```swift
let model = ClaudeLanguageModel(
  name: .sonnet5,
  auth: .apiKey(ProcessInfo.processInfo.environment["ANTHROPIC_API_KEY"] ?? "")
)
```

This key covers development only. When the app ships, it needs App Attest or a proxy on the team's own back end.